# Per-message effort in the Claude API

A Messages API request can carry an effort level, such as `high` or `low`, in its top-level `output_config.effort` field. Per-message effort is a beta feature that sets a different level for later turns of a conversation while that top-level value stays as it was. The new level travels in a `system` message inside the `messages` array.

The reason for this design is the prompt cache. The cache matches on a prefix, the opening part of a request that repeats from one call to the next. A system message added at the end leaves everything before it untouched, so the cached prefix continues to match. Editing the top-level value between requests can invalidate all or part of the cache, and per-message effort is the preferred method for that reason.

Claude Fable 5.1 gives a second reason. On that model, a top-level change steers behavior less reliably. The replies already in the conversation were written at the old level, and Claude Fable 5.1 tends to stay consistent with them.

A level set this way begins at a `user` turn that has new input, and it lasts until a later message changes it. Turns made up only of `tool_result` blocks are not new input, so they do not start the new level.

Ten models support the feature, which needs the `mid-conversation-output-config-2026-07-01` beta value:

- `claude-fable-5-2` and `claude-fable-5-1`
- `claude-mythos-5-2` and `claude-mythos-5-1`
- `claude-opus-5-6`, `claude-opus-5-5` and `claude-opus-5`
- `claude-sonnet-5-6` and `claude-sonnet-5-5`
- `claude-haiku-5-5`

Claude Fable 5 is not among them. Which of the ten are available also depends on the platform.